**Fewer activities than requested is not the end of the feed**

A client that receives a page smaller than its `limit` should not conclude that it has everything; only `has_more` being `false` marks the finish. This paging rule accompanied a December 8, 2026 change, rolled out gradually across parent organizations, to what single-organization keys could read. Those keys gained sign-ins, sign-outs, and changes to the parent's security settings, whereas parent-organization keys were unaffected. All of this concerns the Activity Feed in the Compliance API.